Marta is the architect at a software firm with two lines of business. Individuals use its writing assistant directly, and several other companies buy Claude access that the firm resells. She wants the Claude API to hold a record of each party her firm serves, and she wonders whether people and companies need different kinds of record.

One object fits both. A user profile, in the beta part of the Claude API, is a record of an entity that a platform serves through the API. That entity can be an end-user of the platform's product, such as a writer using Marta's assistant, or a company to which the platform resells Claude access. The object is called `BetaUserProfile`, and its JSON carries `"type": "user_profile"`:

```json
{
  "id": "uprof_011CZkZCu8hGbp5mYRQgUmz9",
  "name": "Example User",
  "type": "user_profile"
}
```

This excerpt shows three of the object's fields.